The `type` field of a Datadog monitor takes one of these values, according to the datadog-api skill in Anthropic's claude-tag-plugins repository: `metric alert`, `query alert`, `service check`, `log alert`, `trace-analytics alert`, `slo alert`, `event-v2 alert`, `composite`, `process alert`, `rum alert`, `ci-pipelines alert`, `audit alert` or `database-monitoring alert`. The separate `overall_state` field is one of `OK`, `Alert`, `Warn`, `No Data`, `Skipped`, `Unknown` or `Ignored`.